**Q: We run an intermediary between MCP clients and skill servers and want to mark skills we've verified. Where does that go?**

Put it in `_meta`. SEP-2640, the MCP Skills Extension (created 2026-04-23, Final), says intermediaries MAY attach provenance or verification annotations to skills through `_meta`, using a reverse-domain prefix of their own. Do not use `io.modelcontextprotocol.skills/`, because that prefix is reserved for the extension itself. Keep in mind that the extension gives these annotations no semantics, so SEP-2640 does not define what a "verified" marker from your intermediary means or how a host should act on it.